A newly made workspace should sit idle, receiving no requests, until safeguards are turned on for it. It gets created on the Workspaces page before any bucket is added, which explains why one option is skipped at that point: the **Enterprise Frontier Safeguards** card requires the bucket. This workspace-first order for the Enterprise Frontier Safeguards beta on Claude Platform on AWS applies to organizations that don't have a Legacy Zero Data Retention (ZDR) arrangement.